The anthropic-sdk-rust repository, Anthropic's Rust SDK for the Claude API, lists its hand-written parts in its `CLAUDE.md`:

- `src/helpers/`
- `src/platforms/`
- `src/credentials/`, except for `cache`
- the `custom` modules of `src/dispatch`, `src/error` and `src/telemetry`
- `src/lib.md`
- `examples/`
- `README.md`

A helper, one of these hand-written pieces, can extend a type that the generator produced. It adds the methods from its own file, in an `impl` block.